Before adding anything to Claude, a software tester likes to know which actions can put new records into her health account and which can remove them. She looks for the exact names.

The Levels connector, which brings Levels glucose, meal and lab data into Claude, shows its tools on its Claude marketplace listing. Four of them create things:

```
create_custom_food
create_food_log
create_log
create_recipe
```

Four of them delete things:

```
delete_check_in_answer
delete_log
delete_manual_lab_results
delete_saved_food
```

These names line up with what the listing says a user can do from the chat: log meals and other entries such as exercise, sleep or water, manage saved foods and recipes, delete any Log (a recorded entry), answer check-ins and add lab results. The tester can tell the two groups apart by their prefixes, `create_` and `delete_`.